**Q: I was handed a Compliance Access Key with only `read:org_audit`. Do I have to request more scopes to get both Security posture events and current results?**

No. The Compliance API exposes claude.ai Security posture data in two places, and `read:org_audit` is accepted by both:

| Source | What it gives you | Accepted scopes |
| --- | --- | --- |
| Activity Feed | Changes over time | `read:compliance_activities` or `read:org_audit` |
| Results endpoint | Each listed control's result at request time | `read:compliance_org_data` or `read:org_audit` |

A key without `read:org_audit` needs the matching alternative for each source it reads: `read:compliance_activities` for the feed and `read:compliance_org_data` for the endpoint.